**So the algorithmic-art skill cares more about how a piece gets generated than about one finished picture. Do I have that right?**

You do. Anthropic's `algorithmic-art` skill in the `anthropics/skills` repository states its principle in one sentence: "Beauty lives in the process, not the final frame." It has Claude begin by creating an algorithmic philosophy, which is a computational aesthetic movement to be expressed through code, and it specifies that this is not static images or templates.

The philosophy has a job to do in the second step. According to the skill, it must guide the next version, which receives it and writes the p5.js sketch, to express ideas algorithmically and not through static images.